A session that is waiting on your client reports itself idle, so a loop that quits on every idle event leaves a Claude Managed Agents turn too early. The fix, in a TypeScript SDK loop over the beta session stream that handles custom tools, is to inspect the stop reason on the event:

```typescript
case "session.status_idle":
  if (event.stop_reason.type !== "requires_action") break loop;
  break;
```

`loop` is the label on the enclosing `for await` statement. Streaming continues in exactly one idle case, the one where `event.stop_reason.type` equals `"requires_action"`.